**`id_token` in the token response**

`id_token` is the field that an app reads from the response of `https://auth.claude.com/v1/oauth/token` in Sign in with Claude, a Beta Service. It arrives with four other fields:

```json
{
  "access_token": "EXAMPLE_ACCESS_TOKEN",
  "token_type": "Bearer",
  "expires_in": 3600,
  "id_token": "EXAMPLE_ID_TOKEN",
  "scope": "openid email"
}
```

The `expires_in` value of 3600 is an example. Signing a user in doesn't require `access_token`. The ID token holds claims, which are facts about the user, and the app has to validate the token before relying on them.